**Windows security policy and the Claude Desktop on 3P workspace**

Windows security policy can block the workspace in Claude Desktop on third-party (3P), which is the standard Claude Desktop application with a managed configuration that turns on third-party inference mode. The problem concerns Windows devices and has its own troubleshooting guide, "Windows security policy blocks the workspace." It is listed separately from two other symptoms: the workspace or Claude CLI failing to download, and endpoint security software blocking chats, tasks, and Code sessions.